**Our gateway has to know which person is behind each model call. We're on Azure, so is the `azure` credential supplier the right pick for self-hosted Claude Managed Agents?**

Not for that requirement. A Microsoft Entra ID token from `supplier: azure` names the server's own Azure identity and contains no person. A gateway that must identify the calling person needs `supplier: oauth_exchange` under `inference.credentials`. That supplier calls an HTTP callback you build, tells it which caller created the session, and exchanges the returned assertion for an access token.

The `azure` supplier fits when the server's identity is enough for the gateway. Before depending on it, run a turn through the gateway under the same identity that your servers will use.